**What is lost when a Claude artifact setting is switched off? Questions from admins**

These answers cover Organization settings > Artifacts on Claude Team and Enterprise plans.

*Does turning off Artifacts delete our work?*
No. Nothing is deleted. However, nobody can open, edit, download or share the organization's artifacts in Claude, not even the people who made them, and nobody can open one to restart it. Shared links, including public links and those for people invited by email, stay broken until Artifacts is on again.

*Does everything go dark?*
Legacy artifacts and live artifacts continue to work. Links already shared to them, or to chat or Cowork files, continue as well. A link shared by republishing one of those items as an artifact does stop working.

*Is turning off one template just as disruptive?*
It isn't. Templates, which admins enable under Templates, are the starting points users pick for a new artifact. Switching one off has no impact on artifacts already made with it.

*What if I clear the plugin chosen for Certified queries?*
Certified queries is a Claude Data beta setting that lets users certify queries for Claude to reuse across the organization. Turning it on involves choosing the marketplace and plugin that store them. Clear that choice and the existing certifications go away; select the same plugin again and they come back.

*What changes if Live sharing is off?*
Live sharing, another Claude Data beta setting, lets a dashboard show results from the sharing editor's connection to colleagues who lack that connector. Without it, anyone opening a dashboard is asked to connect the data source.